**Q: We heard programmatic tool calling slashes costs, so we plan to switch every Messages API agent over. Any reason not to?**

It depends on how your tool calls relate to each other. In programmatic tool calling, Claude writes a script that calls your tools, and Claude sees only what the script prints. That fits lookups that don't depend on each other, such as fetching one timesheet for each engineer on a roster.

The feature helps little when Claude has to reason over each result before it makes the next tool call. Before switching an agent, run some of its usual traffic with and without `allowed_callers`, the tool field that lets the script call a tool, and compare the billed input tokens.